QA lead Amara asks her assistant to resolve Bug #4522 and gets an error, because the tracker requires a Resolution value that nobody supplied. She would rather be asked.

The developer of her team's Model Context Protocol (MCP) server can do that with SEP-2322, Multi Round-Trip Requests (Final, created 2026-02-03). Instead of failing the tool call, the server returns `"resultType": "input_required"` with an `inputRequests` entry. The entry's `method` is `elicitation/create`, a request for information from the user, and its `params` hold a `message` and a `requestedSchema` describing the valid answer:

```json
"result": {
  "resultType": "input_required",
  "inputRequests": {
    "resolution": {
      "method": "elicitation/create",
      "params": {
        "message": "Resolving Bug #4522 requires a resolution. How was this bug resolved?",
        "requestedSchema": {
          "type": "object",
          "properties": {
            "resolution": {
              "type": "string",
              "enum": ["Fixed", "Won't Fix", "Duplicate", "By Design"]
            }
          },
          "required": ["resolution"]
        }
      }
    }
  }
}
```

The client prompts Amara and retries the call with her choice. Protocol changes made after the SEP was finalized are found in the current MCP specification.